After a new matter has been taken in, the choice of what happens next stays with the lawyer in Anthropic's litigation-legal plugin. Claude's part is to lay out options fitted to the intake it has just completed, adapting five defaults that are not binding: draft the X, escalate, get more facts, watch and wait, something else. These make up the next-steps decision tree from the `## Outputs` heading of the plugin's CLAUDE.md. The `/matter-intake` skill in the claude-for-legal repository, which ends on this tree, puts it this way: "The tree is the output; the lawyer picks."